An AI agent does not have to send an email the moment it writes one. It can save the text as a draft, come back to read or change it, then send it, with scheduling available, or delete it instead. The tools for this are `create_draft`, `list_drafts`, `get_draft`, `update_draft`, `send_draft` and `delete_draft`, all provided by AgentMail's connector in the Claude marketplace.